The AI steering committee, as recommended in Anthropic's Enterprise AI Transformation Guide for Life Sciences, is a body that represents critical functions and holds real decision-making authority. It includes a C-suite sponsor who can clear organizational obstacles, functional leaders who understand operational realities, technology executives who grasp implementation requirements, finance representatives who track return on investment (ROI) and budgets, and legal or compliance leaders who can set governance. The guide says successful change management starts with this committee.